To validate its webhook URL, the partner-built Zoom plugin's Node.js chaining example answers Zoom with the JSON object `{ plainToken, encryptedToken }`. The first value is echoed from `payload.plainToken`; the second is that token hashed with HMAC-SHA256 under `ZOOM_WEBHOOK_SECRET` and written as hex. This reply is sent before any signature verification runs, and it applies only when the event name is `endpoint.url_validation`.

```js
const encryptedToken = crypto.createHmac('sha256', process.env.ZOOM_WEBHOOK_SECRET).update(plainToken).digest('hex');
return res.json({ plainToken, encryptedToken });
```